The Orbit by Postman API and MCP Server plugin holds the Verified developer tier in the Claude marketplace. A Verified plugin is one that comes from a developer whose identity Anthropic has verified. The marketplace files this plugin, which discovers APIs using Postman Orbit, under two categories: Engineering and APIs.